**Pins exempt from the update prompt on Agent Platform**

Exempt pins are model pins that Claude Code doesn't offer to update at startup on Google Cloud's Agent Platform, formerly Vertex AI. A pin in the `env` block of managed settings is one. Claude Code v2.1.354 or later adds two more kinds. The first is a pin in the `env` block of project settings, local settings, or settings passed with `--settings`. The second is a pin whose `VERTEX_REGION_CLAUDE_*` variable, a per-model region override, names a region other than `global`, the default region, or the newer version's region.